**Q: We never display Claude's reasoning to anyone. Safe to ignore thinking when we plan context budgets and prompt caching?**

No, hidden thinking still affects both. Thinking, the reasoning Claude does before answering, counts against the context window, so leave room for it. Output tokens cover the full thinking even when the response shows only a summary or nothing. To see how many went to reasoning, read `usage.output_tokens_details.thinking_tokens`.

Prompt caching needs attention too, because some things invalidate the cache in requests that use thinking. Check your cache hits after you enable it instead of assuming they carry over. Placement also matters: `cache_control` on a thinking block is rejected with a 400 error (`Extra inputs are not permitted`). Put the breakpoint on a later block, and the thinking before it gets cached along with it.